**Okay, the identity provider for our internal MCP server lives entirely inside the corporate network. Our Claude Enterprise tunnel already reaches the MCP server, so OAuth should just follow along, right?**

It won't. An MCP tunnel route to the MCP server doesn't cover the OAuth authorization server, which is your identity provider. When only your network can reach that server, members can't sign in from Claude. The fix is to send Claude's calls to the authorization server through the tunnel as well.

You can skip this extra setup only when all three of these are true of the authorization server:

- It's public.
- It publishes public endpoint URLs.
- It has no source-IP allowlist that blocks Anthropic.

An identity provider that's internal only fails the first condition, so yours needs the setup.